**Q: A colleague told me that with Zoom's Custom UI mode on Windows I won't have to write any paint code for the video. That sounds too easy. Is it true?**

Your colleague is right. In Custom UI mode of the Zoom Meeting SDK for Windows, the mode in which your app creates its own meeting window, the app does zero video rendering. You write no `WM_PAINT` handling, no GDI calls and no `BitBlt` to get video on screen, because the SDK handles 100% of video drawing internally. The Zoom plugin for Claude lists this among the key architectural facts on its Custom UI architecture page. Your app remains responsible for layout, window management and UI elements.